**No browser sign-in appears for an OAuth-protected MCP server**

If an agent connects to a Model Context Protocol (MCP) server that requires authorization and no browser window opens for sign-in, that is the expected behavior of the Claude Agent SDK. The MCP specification does support OAuth 2.1, but launching a browser and walking through an interactive OAuth flow are not things the SDK does. An application that needs such a server's external tools can obtain the access token itself and hand it over through the `headers` field of the server configuration.